Did election-night traffic really run on Priority Tier? The developer of a newsroom fact-checking assistant has been guessing from application logs and wants the organization's own record. For a Claude Console organization, the legacy Usage and Cost API has it in the usage endpoint. Grouping by `service_tier` splits token counts per tier, and the rows to read carry the value `priority`:

```bash
curl "https://api.anthropic.com/v1/organizations/usage_report/messages?\
starting_at=2025-01-01T00:00:00Z&\
ending_at=2025-01-08T00:00:00Z&\
group_by[]=service_tier&\
bucket_width=1d" \
  -H "anthropic-version: 2026-10-21" \
  -H "x-api-key: $ANTHROPIC_ADMIN_KEY"
```

Filtering on the service tier works as well when only that tier matters. The call needs Admin API credentials, here a Console Admin API key. Looking for the matching charges in `/v1/organizations/cost_report` turns up nothing, because Priority Tier costs are not available there.